The MCP connector on Claude Platform (beta) is not limited to one server per call: a single Messages API request can connect to multiple Model Context Protocol (MCP) servers. Each one is an entry in the `mcp_servers` array. The connector also handles visual output, since it can get images from MCP tools, with charts and screenshots as typical examples.